**If cached tokens are ignored by the Claude API's input rate limit, does that make them free as well?**

They're exempt from the limit, but they still appear on the bill. Tokens read from the prompt cache are charged at the cache read rate, a fraction of the base input price that differs by model.

What you gain from the exemption is throughput. Suppose your limit is 2,000,000 input tokens per minute (ITPM) and 80 percent of your input is served from the cache. The uncached 2M fills the limit, and another 8M cached tokens pass without counting, for an effective 10,000,000 total input tokens per minute. This applies to the default ITPM limits. Tokens being written to the cache do count toward ITPM.